**Q: We're tidying up an old organization, and I assumed I could loop over everybody and delete them with the Claude API until it's empty. The final delete gave me a 400. What happened?**

Check `error.details.error_code` in the response body. On the last remaining person, it will be `cannot_remove_last_member`. The Claude API's Remove User endpoint (`DELETE /v1/organizations/users/{user_id}`) returns that code with HTTP status 400 when the user you're removing is the organization's only member, so a loop like yours stops at the final person.

If that particular user has to go, add another member to the organization first, and then send the DELETE request for them again.